**Q: If `blockedMarketplaces` is malformed in managed settings, Claude Code blocks all marketplaces to be safe, right?**

It doesn't. Blocking every marketplace would block sources the policy never named, so a wholly invalid `blockedMarketplaces` value is dropped with a warning. On Claude Code v2.1.277 or later, problems with single entries are handled in two ways:

- An invalid entry is stripped, and the valid entries stay enforced.
- An entry that parses but can never match, such as a `hostPattern` regex that doesn't compile, is kept with a warning. It blocks nothing until you fix it, though marketplace restrictions stay active.

Releases earlier than v2.1.277 drop the whole key when its value or any one entry is invalid.